**Should I strip thinking blocks from the turns I keep after a Claude compaction summary?**

*I figured I'd tidy up those messages, since I'm compacting to save space anyway.*

Leave them alone. Keep-tail compaction, the beta pattern on the Claude Messages API (header `compact-2026-09-04`) that summarizes older turns and retains recent ones, expects the kept turns to be resent exactly as your history holds them. That includes their thinking blocks.

With the Python SDK, this follows naturally if you store each reply's full content and reuse the slice unmodified:

```python
history.append({"role": "assistant", "content": response.content})
# later, after compacting history[:split]
history = [{"role": "assistant", "content": summary.content}, *recent]
```

In that snippet, `recent` is `history[split:]` and `summary` is the compaction response. If you need more room, move the cut so that fewer turns are kept.